**Q: I added the permissions to our Entra app for the Claude Office add-in. I figure admin consent only matters for the Outlook mail permissions, so I can skip it for a gateway setup. Right?**

A: No, the step applies to every use case. The claude-for-msft-365-install plugin says that Outlook (Graph), gateway or bootstrap authentication, keyless direct Foundry and Bedrock WIF (workload identity federation) setups all finish the same way: open *API permissions* and click **Grant admin consent for &lt;tenant&gt;**. If you skip it, every user sees a consent prompt, and users are blocked if user consent is disabled. The error `AADSTS65001` (consent required) means that consent wasn't granted, or that a permission was added afterwards and you need to grant it again.